**Q: I'm converting runs to Allotrope Simple Model with the instrument-data-to-allotrope skill from Anthropic's bio-research plugin. I assumed the name of the person who ran the analysis is stored with the instrument details in `device-system-document`. Correct?**

No. In the Allotrope Simple Model (ASM) hierarchy shown in the skill's Field Classification Guide, `analyst`, the field for who performed the analysis, belongs to each `<technique>-document`. Those documents are the array entries that hold per-run or per-sequence data, while `device-system-document` is for instrument hardware information.

Each `<technique>-document` holds four items: `analyst`, a `measurement-aggregate-document`, a `processed-data-aggregate-document` and a `calculated-data-aggregate-document`. The three aggregate documents are siblings of `analyst`, and each contains its own array of measurement, processed-data or calculated-data entries.